**Reading one Python call, argument by argument**

The call below uses the Python SDK to create an agent in Claude Managed Agents (beta). Its arguments show how tools are attached.

```python
agent = client.beta.agents.create(
    name="Coding Assistant",
    model="claude-opus-5-6",
    tools=[
        {
            "type": "agent_toolset_20260401",
            "configs": [
                {"name": "web_fetch", "enabled": False},
            ],
        },
    ],
)
```

**`name` and `model`** label the agent and select `claude-opus-5-6` as its model.

**`"type": "agent_toolset_20260401"`** brings in the built-in toolset. With nothing else specified, eight tools would be active: `bash`, `read`, `write`, `edit`, `glob`, `grep`, `web_fetch` and `web_search`. Amazon Bedrock is the exception, since web fetch and web search are unavailable on that platform.

**`configs`** adjusts individual tools. The single entry here removes `web_fetch` and leaves the rest of the set enabled.

**The inner `name`** identifies which tool an entry applies to, and its value is the tool's own name, such as `grep` or `web_fetch`. An optional `type` field may accompany it with the identical value. In the C# and Go SDKs the three fields are written `Configs`, `Name` and `Type`.

This call covers one of three sources of tools. Built-in tools are the ones that the agent uses autonomously within a session. Custom tools are defined by you: your application runs them and returns the results, which the agent uses to continue the task. Tools hosted on an MCP server reach the agent through the MCP connector.